On her first day with a borrowed laptop, a bootcamp student named Aisha is told to get ngrok working before the afternoon lab. She has no idea whether the previous user left anything installed, and she has never signed in to the tool.

The skill for this starting point is ngrok-setup, part of the Ngrok Agent Skills plugin in the Claude marketplace. Its job is to get a user authenticated and ready to use ngrok on whatever surface the task needs, whether that is the agent CLI, an SDK, or infrastructure-as-code. It addresses both of her unknowns. First, it detects what is already installed, which settles the question about the laptop's leftovers. Second, it walks through the authtoken step, the authentication part of setup, which is a one-time step.